Claude Fable 5 marks a dividing line in how Silas Alberti, SVP of Research at Cognition, describes agents inside Devin, the company's AI software engineer. "Before Fable, you could delegate agents that could stay on-task for a couple of minutes, maybe an hour," he said. Past that point, sessions drifted. An earlier model asked to weigh five ideas at once would lose track and get confused.